The skill facebook-post-copy-variants, part of the Facebook Posts Skills - Automations.app plugin in the Claude marketplace, writes captions. The plugin's listing specifies native organic Facebook Page post captions that have clear hooks, specific proof and a truthful call to action. The skill is one of 12 Agent Skills in the plugin, and it is for organic Page posts only, not Ads, Reels or publishing.